**Lab notes: bringing a "staging" workspace onto a limited CMEK key by hand**

*Goal.* Give a new Claude Platform workspace, "staging", the use of our customer-managed encryption key (CMEK) in AWS KMS. The key's policy already names the workspaces allowed to use it, each by its compartment ID.

*Entry 1.* Created "staging" and left it without the key. The compartment ID must reach the policy before the key is attached, so a new workspace starts out with no key.

*Entry 2.* Opened https://platform.claude.com/data-controls/retention, the Data retention page of the Claude Console. Chose "staging" in the dropdown menu at the top, since that menu decides which workspace is displayed. Copied the **Compartment ID** found under **Encryption key**.

*Entry 3.* Prepared the new key policy JSON. In the statement `AllowAnthropicCMEKCrypto`, added the copied ID to the list for `kms:EncryptionContext:anthropic:compartment_uuid` and kept the IDs that were already there.

*Entry 4.* Applied the policy at https://console.aws.amazon.com/kms in five steps:

1. Opened the key and clicked the **Key policy** tab.
2. Clicked **Switch to policy view**. This step applies only when the option is visible.
3. Clicked **Edit**.
4. Replaced the JSON with the prepared key policy.
5. Clicked **Save changes**.

*Entry 5.* Attached the key to "staging".

*Order to repeat for the next workspace:* create it without the key, copy the compartment ID, add the ID to the key policy, attach the key.